Claude for Open Source is an Anthropic offering that takes applications, and it is one of three open-source security efforts linked from Anthropic's cybersecurity solutions page, where readers are invited to "Apply through Claude for Open Source." The other two are Anthropic's CVD policy, where CVD stands for coordinated vulnerability disclosure, and its work with the Linux Foundation. All three appear under Anthropic's commitment to supporting open-source security.